An empty or short result from a per-customer poll doesn't prove that a platform has seen all of that customer's Enterprise Frontier Safeguards (EFS) Safety Cases. The way to verify is an unfiltered list, compared with the customer's ID on `transcripts[].user_profile_id`, which is `transcripts[].userProfileId` in Java, `transcripts[].userProfileID` in PHP and `Transcripts[].UserProfileID` in C# and Go. The narrowing itself, which can leave a case out, comes from the `user_profile_id` query parameter (Java: `userProfileId`; PHP: `userProfileID`; C#, Go: `UserProfileID`).